A DevOps engineer named Kwame is packaging his first Claude Code plugin, `deploy-kit`. It leans on two other plugins: a logger where any release will do, and a vault plugin he has tested at only one minor version. He is unsure which file records this and whether both kinds of requirement fit together.

Both belong in the plugin's manifest, `.claude-plugin/plugin.json`, inside an array called `dependencies`. The array can mix unversioned and constrained entries:

```json
{
  "name": "deploy-kit",
  "version": "3.1.0",
  "dependencies": [
    "audit-logger",
    { "name": "secrets-vault", "version": "~2.1.0" }
  ]
}
```

Here `"audit-logger"` is a bare string, so `deploy-kit` accepts any version of it. The object for `secrets-vault` adds a version constraint, the semantic-version range `~2.1.0`. The top-level `version` of `3.1.0` describes `deploy-kit` itself.